**Q: Our plugin is set to `true` in managed `enabledPlugins`, so it's officially ours. Why is Claude Code's `allowManagedModsOnly` refusing its mod?**

Being enabled in managed `enabledPlugins` isn't enough. The plugin can still count as a user's, which is what happens to a directory plugin that misses a condition, such as having its marketplace named by absolute path or being listed by relative path. Its mod, the code it runs inside Claude Code, is then treated this way:

- It runs among users' mods.
- `prependPlugins` and `appendPlugins` skip it.
- `allowManagedModsOnly` refuses it.
- `allowManagedHooksOnly` keeps it from loading.

To see why, search the user's debug log for a line that starts with the plugin's id and this text:

```text
is enabled by managed settings, but
```